Reviewing a pull request for a TypeScript grant-research agent, a senior engineer notices that no beta header appears anywhere in the code, although Claude Managed Agents is in beta. She nearly blocks the merge.

Managed Agents, the Anthropic-hosted surface for server-managed stateful agents, does require a beta header: `managed-agents-2026-04-01`. The pull request is still fine, because the SDK sets that header automatically on every call in these four groups:

```text
client.beta.agents.*
client.beta.environments.*
client.beta.sessions.*
client.beta.vaults.*
```

Since the agent's code creates its agent, environment, sessions, and vaults through those SDK namespaces, nothing has to be added by hand. The requirement itself applies to Managed Agents regardless, so a teammate testing with cURL has to include `managed-agents-2026-04-01` in the request.